Claude Code Skills are custom Agent Skills kept on the filesystem as directories with a `SKILL.md` file, and Claude discovers and uses them automatically. They need no API upload and are separate from Skills on claude.ai and the Claude API. The location sets the scope:

- Personal: `~/.claude/skills/`
- Project-based: `.claude/skills/`

Claude Code plugins provide a further way to share them.